Having been selected for a limited beta on one Anthropic organization is not enough to use it on Claude Models on Google Cloud (Anthropic managed). Setup there creates a fresh organization, and the beta access has to exist on that one too. A second thing also stays behind with the old organization and should not be assumed to cover the new one: its Zero Data Retention arrangement.